How does a homework-help platform serving many schools find out that Anthropic has acted against one of them? The platform already sends Claude requests with user profiles, which tell Anthropic which end customer each request is for. Its developer wants a morning report and, ideally, an alert.

October 2026 brought one tool for each need:

- **Checking, added October 21.** User profiles gained the `enforcement_status` and `enforcement_actions` fields, which show whether Anthropic has restricted or banned an end customer. Listing profiles with the `enforcement_status[]` filter finds those with an open restriction or ban, which suits the morning report.
- **Being notified, added October 20.** Organization webhooks in the Admin API cover a profile being restricted or banned, and the end of that restriction or ban.

The webhooks were in beta with the `webhooks-2026-10-07` beta header, and access had to be requested from the Anthropic account team.